Farmers renting equipment through a chat assistant gain a delivery-scheduling tool once they confirm a booking. The app announces it with `tool_addition` in an appended `role: "system"` message. Now the developer plans to route cheaper turns to Claude Sonnet 5 and assumes that those tool changes will travel along.

They will not be accepted. On the Claude API, `tool_addition`, `tool_removal` and `clear_at` go with mid-conversation `role: "system"` messages. A model that the Mid-conversation system messages page does not list, Claude Sonnet 5 for example, accepts neither the messages nor any of those three.

Check each model in the route against that list. For an unlisted model, leave the system messages out of its requests only, place the tools and instructions still in force in its top-level `tools` and `system`, and keep the stored history whole.